There are two ways to gauge how big a Claude conversation's next request will be before choosing to summarize it with on-demand compaction (beta header `compact-2026-09-04`). One is to submit the same messages to the token counting endpoint. The other is arithmetic on the last response's `usage`: sum `input_tokens` and `output_tokens`, since the reply gets sent back too. Prompt caching changes the sum, because tokens up to the last cache breakpoint aren't in `input_tokens`. In that case also add `cache_creation_input_tokens` and `cache_read_input_tokens`.